Nadia is building an editor plugin that talks to outside servers. One server asked it for two things at once, and she gathered both answers but labeled them `answer1` and `answer2`. The server could not tell which was which.

The Model Context Protocol (MCP) 2026-07-28 schema defines the format she needs. `InputResponses` is a map of client responses to server-initiated requests. Its keys correspond to the keys in the `InputRequests` map that the server sent, and each value is the client's result for that request. The identifiers are assigned by the server, so the client does not make up its own.

If the server asked under `github_login` and `capital_of_france`, Nadia answers under those exact two keys. For a `prompts/get` request, `GetPromptRequestParams` has an optional `inputResponses` field of type `InputResponses` that holds such a map.